Lucia builds internal tools for a print shop. Her Rust chatbot launches a Python tool server when it starts, and she has been ending that server by hand in the process list whenever she finishes a session.

The Rust client in the Model Context Protocol (MCP) tutorial "Build an MCP client" gives that job to a `cleanup` method. It stops both the MCP session, which is the client's connection to the server, and the child process that runs the server:

```rust
async fn cleanup(&mut self) -> Result<()> {
    if let Some(session) = self.session.take() {
        let _ = session.cancel().await;
    }
    Ok(())
}
```

`take()` removes the session from the client, so nothing is cancelled when no session exists. The result of `session.cancel().await` is discarded with `let _ =`, and the method returns `Ok(())` either way. Lucia adds it inside `impl MCPClient` and calls `client.cleanup().await` from `main` before exiting.